# Design note: letting the system prompt sequence a Claude Managed Agents team

The Claude Cookbook's sales-proposal example (May 3, 2026) builds a team on Claude Managed Agents (beta) with the Python SDK. Two arguments of one `client.beta.agents.create` call divide the design. The `multiagent` field says who is on the team, and `system` says how the coordinator, the agent in charge, should use them.

```python
coordinator = client.beta.agents.create(
    name="Proposal Writer",
    model=MODEL,
    system=SYSTEM_PROMPT,
    tools=[{"type": "agent_toolset_20260401"}],
    multiagent={
        "type": "coordinator",
        "agents": [
            prospect_researcher,
            case_study_picker,
            pricing_modeler,
            {"type": "advisor", "model": ADVISOR_MODEL},
        ],
    },
    betas=["managed-agents-2026-04-01"],
)
```

`SYSTEM_PROMPT` stands for the prompt text, and both model variables default to `claude-opus-5` in the example. The first three roster items are IDs of existing agents. The fourth is an advisor, a roster entry meant for a stronger model. It isn't an agent, holds no tools, and can't be spawned or messaged.

The prompt is a numbered list. It names each subagent with the inputs to send, places the advisor consultation just before writing, and gives `/mnt/session/outputs/proposal.md` as the destination. Research and pricing start in parallel, while the case-study picker runs after the researcher returns the priorities that it scores against.

When the coordinator calls its advisor tool, the platform shows the advisor model the conversation up to that point and feeds the guidance back into the turn. Scheduling the call late lets it check the case-study picks and the pricing framing.

Input paths named in the prompts come from mounted files. Each file is uploaded and then listed in the `resources` passed at session creation:

```python
f = client.beta.files.upload(file=("pricing_rules.md", PRICING.encode(), "text/plain"))
resources.append(
    {"type": "file", "file_id": f.id, "mount_path": "/mnt/user-data/pricing_rules.md"}
)
```

`PRICING` is the rules text as a string.